`compact_before_next_turn()` on the Anthropic Python SDK tool runner accepts the same config as the `compaction` param of `messages.create()`. One use is supplying your own summarization instructions, which say what the summary replacing the conversation history should keep. A second call made before the compaction has run replaces the pending one. The feature is in beta, and the runner must be created with `betas=["compact-2026-09-04"]`.

```py
runner.compact_before_next_turn({"type": "summarize", "instructions": "Keep the page URLs found so far."})
```